**How many tools does the Productboard connector for Claude have?**

It lists 24 tools, and their names fall into two groups by prefix. Thirteen begin with `documents_`, among them `documents_create_document`, `documents_get_comments` and `documents_move_item`. The other eleven begin with `entities_`, among them `entities_get_entities`, `entities_hybrid_search` and `entities_list_portals`. Productboard is a product management platform where teams capture customer feedback, plan features and initiatives, and write specs, and the connector lets Claude work directly with that data. A Productboard workspace admin needs to turn on MCP access before the connector and its tools can be used.